**Are there models that support Claude's threshold compaction on some platform but show up on neither Foundry variant nor Google-managed Google Cloud?**

Yes, two: Claude Mythos Preview and Claude Haiku 4.5. Neither is listed for threshold compaction on Claude Models on Google Cloud (Google managed), Microsoft Foundry (hosted on Anthropic) or Microsoft Foundry (hosted on Azure).

Elsewhere they do appear. On the Claude API, Claude Mythos Preview is listed for both the Messages API and Managed Agents, whereas Claude Haiku 4.5 is listed only for Managed Agents. For a Haiku model on those three offerings, Claude Haiku 5.5 is listed on each. Threshold compaction is the beta feature that automatically summarizes older context when a conversation reaches a token threshold.